`error.details.error_code` in the response body carries the specific error codes of the Claude API's beta Create a Message Batch endpoint (`POST /v1/messages/batches`). Four codes come with HTTP 400: `claude_code_key_creator_not_member`, `cmek_key_disabled`, `organization_on_hold` and `workspace_human_review_disabled`. The code `linked_billing_required` comes with HTTP 403, and `enforced_spend_limit_reached` comes with HTTP 429. The endpoint can also return the general HTTP errors that any method can return.